**Three categories that list options only**

Three of seven connector categories come with suggested products but no ready-made MCP server in Anthropic's `human-resources` plugin, part of the knowledge-work-plugins repository. An HR team that wants to link its applicant tracking system, its human resources information system or a compensation data tool will find nothing pre-configured for them, only lists of other options. The placeholders for those categories are `~~ATS`, `~~HRIS` and `~~compensation data`.